**Decision guide: human review and storage settings on a Claude platform Workspace**

In the beta Workspaces API, a Workspace's human review setting is represented by `BetaAnthropicHumanReview`, and `BetaAnthropicHumanReviewParam` sets whether Anthropic's human review applies to the Workspace's inference data. Each is an object whose `type` is `"disabled"` or `"enabled"`. Each of the two choices has a storage condition, and a request that would break it fails with HTTP status 400.

**If human review will be enabled,** check `inference_data_privacy.safeguards_storage`. Anthropic doesn't offer human review of data in a customer's own storage, so this setting cannot be External Storage while `inference_data_privacy.human_review` is enabled. A request that would produce that combination receives `error_code: "human_review_on_with_external_storage"`. There are two ways out: change `human_review` to `disabled`, or change `safeguards_storage` to `internal`.

**If human review will be disabled,** check `inference_data_privacy.transcripts_storage`. Turning review off makes the organization the reviewer of its own flagged requests. The error `transcripts_storage_required` is returned when a request would leave `inference_data_privacy.human_review` disabled with `transcripts_storage` not set to External Storage, because for that Workspace the organization can receive its flagged requests only in that storage.

| Resulting `human_review` | Resulting storage | Error (HTTP 400) |
|---|---|---|
| enabled | `safeguards_storage` is External Storage | `human_review_on_with_external_storage` |
| disabled | `transcripts_storage` is not External Storage | `transcripts_storage_required` |

Both errors are described in terms of the state in which the request would leave the Workspace.